Two colleagues at a DAO each kept a wallet list, and the treasurer merged them in a hurry. One row now pairs a Bitcoin address with ETHEREUM, and the same wallet may appear twice.

When the list goes into Tres Finance through the tres-wallets-upload skill of the TRES Finance plugin for Claude Code, validation covers both mistakes. Claude is told to flag obvious mismatches between address and network, such as a `0x...` address on SOLANA or a Bitcoin address on ETHEREUM.

Duplicates within the batch are found by the pair `(identifier, parentPlatform)`, meaning the address together with its network. If two rows share that pair, the skill has Claude mark both rows as errors, not only the second one. The treasurer then sees both row numbers in the error list and corrects the data before uploading.